**MCP Inspector**

The MCP Inspector is a tool for validating a Model Context Protocol server, and developers building a connector should use it before connecting the server to Claude. It serves three purposes at that stage: verifying that the server complies with the protocol, exercising the server's auth flow, and inspecting the schemas of the server's tools.